A file check, part of Inference hooks and currently in beta, examines a file that a member of a Claude Enterprise organization uploads on claude.ai. With **Check files** on, the `file` event fires for a covered file before the file is stored, and the organization's AI security server allows or denies it. Coverage is partial: file checks apply to only some uploads, and they don't cover every way that content reaches Claude.